**Download File across platforms**

Download File (`/v1/files/{file_id}/content`) has curl examples for four platforms, each with its own base URL and authentication method. The Claude API uses `api.anthropic.com` with an API key as a bearer token. Claude Platform on AWS uses `aws-external-anthropic.$AWS_REGION.api.aws` with SigV4 signing. Google Cloud (Anthropic managed) uses `claude.googleapis.com` with a gcloud access token. Microsoft Foundry uses `$ANTHROPIC_FOUNDRY_RESOURCE.services.ai.azure.com` with an `api-key` header. Every example sends `anthropic-version: 2026-10-21`.